Marcus, a developer on an HR analytics team, is frustrated that his research assistant finishes its web lookup before it even starts querying the company database, leaving people waiting.

Anthropic's guide "Building Effective AI Agents" addresses this in its hypothetical single-agent research example. Claude receives a request to research remote work productivity tools and compare them with internal productivity metrics. It notices that the external research doesn't initially depend on the internal data, so it splits the work into parallel searches and plans to correlate the findings at the end.

It then uses its native parallel tool calling to run two tools at once, both connected through the Model Context Protocol (MCP): a web search tool for adoption data and a SQL database tool for internal metrics. The guide says running them concurrently reduces total response time significantly.